**Whether Claude Code takes its own notes by default, and how to change it**

The default for auto memory, Claude's self-written notes, depends on where Claude Code runs. A local session starts with it on. Outside Claude Tag sessions, a session in a self-hosted environment starts with it off. To switch it, run `/memory` in a session and use the auto memory toggle, which can't re-enable the feature from a background session or one launched by another Claude Code session. Your choice is stored in user settings, `~/.claude/settings.json`, under the key `autoMemoryEnabled`.